`BetaManagedAgentsSessionStatusTerminatedEvent` is one of two signals that a turn has ended in a Claude Managed Agents (beta) session streamed with the C# SDK. It ends the loop unconditionally. The other signal is an idle event whose stop reason is not `BetaManagedAgentsSessionRequiresAction`. If the stream closes before either event arrives, the turn is still unfinished and the client has to reconnect.

```csharp
bool done = false;
await foreach (var e in stream.Enumerate())
{
    if (e.Value is BetaManagedAgentsSessionStatusTerminatedEvent) done = true;
    if (e.Value is BetaManagedAgentsSessionStatusIdleEvent idle)
        done = idle.StopReason.Value is not BetaManagedAgentsSessionRequiresAction;
    if (done) break;
}
if (!done) throw new IOException("The stream ended before the turn did; reconnect.");
```